An in-house legal team represents a single client, so it has no need to separate one client's context from another's and works from practice-level context alone. For that reason Anthropic's corporate-legal plugin in the claude-for-legal repository ships with matter workspaces disabled. A private-practice user has them switched on at cold-start, the plugin's setup interview. The other route is a manual edit under the `## Matter workspaces` heading of the practice-level CLAUDE.md.